# Annotated Request: Reading a Cached Claude Prompt Line by Line

This request body for the Claude Messages API is the one Anthropic uses to show prompt caching with cURL. Prompt caching reuses a stable prefix, the leading part of a prompt that many requests share.

```json
{
  "model": "claude-opus-5-6",
  "max_tokens": 16000,
  "system": [
    {"type": "text", "text": "<large shared prompt...>", "cache_control": {"type": "ephemeral"}}
  ],
  "messages": [{"role": "user", "content": "Summarize the key points"}]
}
```

**`"system": [`** The square bracket matters for reading the rest. The large shared prompt is given as an array with a single text block in it.

**`"cache_control": {"type": "ephemeral"}`** The marker is the third key of that block, written beside `type` and `text`. The rule for placement is to mark whichever block closes the stable prefix. With only one system block, that block is the one.

**`"messages": [...]`** The user's instruction, "Summarize the key points", is left without any `cache_control`.

One variation extends the marker. To ask for an entry that lives one hour, add `ttl` with the string `"1h"` and keep the type as it is, giving `"cache_control": {"type": "ephemeral", "ttl": "1h"}`.

The proof of caching is in the response. Its `usage` object includes `cache_creation_input_tokens` and `cache_read_input_tokens`, and those two fields are where a developer verifies hits. With the JSON response stored in a shell variable named `response`, `jq` extracts them:

```bash
echo "$response" | jq -r '.usage.cache_creation_input_tokens'
echo "$response" | jq -r '.usage.cache_read_input_tokens'
```